**Q: New to this action. Once Claude has reviewed a plugin in scan-plugins, where do the results end up, and what if the review never completes?**

The scan-plugins action from anthropics/claude-plugins-community parses Claude's JSON verdict, redacts credential-shaped strings from it, and emits annotations with line numbers into `marketplace.json`. These are `::warning` annotations, or `::error` when `fail-on-findings` is set. It also writes a step-summary table with passes/violations and the network-calls/software-install flags. An entry that cannot be reviewed at all, because of a clone failure, being too large, an error, a timeout or an answer that isn't exactly a verdict, is listed as "not assessed". With `fail-on-findings`, such an entry fails the step instead of passing unreviewed. The log carries a short redacted diagnostic and never the raw model output.